**Implementing any feature with the Zoom Meeting SDK for Windows**

Adding a feature such as audio or chat follows the same route each time, by the claim of the Zoom plugin's zoom-meeting-sdk-windows skill. The meeting service hands over a singleton controller. The developer writes a listener class, in observer style, that implements all the methods its event interface requires. Passing the listener to `SetEvent()` connects it, after which the controller's own methods drive the feature. The skill calls this its universal pattern.

```cpp
audioCtrl->SetEvent(new MyAudioListener());
audioCtrl->MuteAudio(userId, true);  // Use feature
```